Compound data in Anthropic's Bio-Research plugin comes from an included ChEMBL MCP server, with PubChem and DrugBank named as alternatives that are not included servers. These three sit in the plugin's Chemical database category. Files in the bio-research folder of anthropics/knowledge-work-plugins refer to the connected tool of that category by the placeholder `~~chemical database`.